After cleaning up every place its code rewrote old messages, a fantasy-sports advice app still sees discarded reasoning in its test report. The leftover cases all come from chats that began on Claude Mythos 5.2 and later moved to a different model that cannot read the earlier `thinking` blocks.

Two checks share the Claude API response under preserved thinking. One compares the replayed history with what produced each block and reports `prefix_binding_mismatch`. A separate model check decides whether the current model can read a block at all and reports `model_binding_mismatch`. The leftover entries are the second kind: expected, unbilled, not a 400 in any test to date, and not a bug in the app's harness.

They still mean reasoning was lost, so the report should state them in their own count. Only `prefix_binding_mismatch` measures whether the app's history edits are fixed.